Photo credits in a travel magazine's layout tool are often just a photographer's handle, beginning with an at-sign. The developer wants to send one to Claude from the terminal as ordinary text, not as the name of a file.

In the `ant` CLI, a leading `@` in a stdin document or a structured flag value marks a file reference, so it must be escaped to travel as text. The right escape depends on the quotes in the YAML or JSON itself. Double-quoted YAML or JSON takes `"\\@username"`. Single-quoted or unquoted YAML takes `\@username`.

```bash
ant messages create --model claude-opus-5-6 --max-tokens 1024 \
  --message '{role: user, content: [{type: text, text: "\\@username"}]}'
```

The single quotes around this whole value belong to the shell and play no part in the choice. The string inside uses double quotes, so it needs two backslashes.